**I came back from a long lunch and Claude Code suggested I run `/clear`. Why? It also once flagged a background command as stuck, which I hadn't seen before.**

Both notices came with Claude Code 2.1.84, released March 26, 2026. The first is the idle-return prompt, which that release added to nudge users returning after 75+ minutes to run `/clear`. Its purpose was to reduce unnecessary token re-caching on stale sessions.

The second concerns background bash tasks. Version 2.1.84 made a background task that appears stuck on an interactive prompt surface a notification after about 45 seconds. When that notification shows up, check whether the command is waiting for input.